`Could not re-enter your worktree <path>` is an interactive resume message from Claude Code. It means Claude Code couldn't vouch for the session's git worktree, its separate working directory, from the place where you launched. The most common cause is launching from inside the worktree. Claude Code keeps the worktree binding, the session's link to that worktree, and the rest of the message names the fix, such as `Run the resume from the project checkout`.